**Every thinking block in my conversation came back flagged `prefix_binding_mismatch`. Do I have to hunt through all forty messages?**

Start with `system` and `tools`. When all the blocks are listed, those two fields are the first place to look. These entries appear in the Claude API's `input_transformations` array, which you get with the `thinking-binding-controls-2026-08-01` beta header, and the reason means that the content before a thinking block no longer matches what the block recorded.

The general method is to take the `path` of the first entry, such as `messages.1.content.0`, and compare `system`, `tools`, and `messages` up to that point. Your baseline is the conversation as it stood when Claude produced that block.